The AFT Gold Standard is the privacy standard set by the American Federation of Teachers (AFT) for student data protection. Anthropic says that Claude for Teachers, its free offering for US K-12 educators and districts, is informed by the AFT Gold Standard and built to it. Anthropic lists this alongside FERPA-aligned terms and model training being off by default for verified educator accounts.